The credential for a cURL call to the Claude Messages API depends on who is calling. A CI job or similar workload takes its token from Workload Identity Federation. A holder of a Developer API key may send that key rather than a token. A person who has signed in with the CLI can pass the sign-in's access token as a bearer token, together with the content type and API version headers:

```bash
curl https://api.anthropic.com/v1/messages \
  -H "Authorization: Bearer $(ant auth print-credentials --access-token)" \
  -H "anthropic-version: 2026-10-21" \
  -H "content-type: application/json" \
  -d '{"model": "claude-opus-5-6", "max_tokens": 1024, "messages": [{"role": "user", "content": "Say hello."}]}'
```

The token in this request comes from `ant auth print-credentials --access-token`.